**Supported Haiku options on the Claude API**

*Which Haiku model IDs can I put in new code and still be on something Anthropic recommends?*

There are two, both in the Active state, which means fully supported and recommended for use. `claude-haiku-5-5` has a tentative retirement date of not sooner than October 7, 2027. `claude-haiku-4-5-20251001` has one of not sooner than October 15, 2026.

The wording "not sooner than" marks the earliest possible retirement. Neither model has been deprecated, but `claude-haiku-5-5` has the later floor by almost a year. Avoid `claude-3-5-haiku-20241022` and `claude-3-haiku-20240307`, which are retired, so requests to them fail. All of this describes Anthropic-operated platforms; Amazon Bedrock and Claude Models on Google Cloud (Google managed) set their own schedules.